Timing matters when a network team plans to block direct access to Anthropic for an MCP tunnel stack that is already live in Claude Enterprise. Any tunnel client that hasn't been told where the HTTP forward proxy is will drop its connection when the block takes effect, whether the block comes from the team or from the egress policy. The signal that the route can close is a passing result from the tunnel client's `doctor` command.